**What does an Anthropic account executive actually see when Adam Ward's digest arrives?**

A Slack direct message, delivered every Monday morning. According to Ward's August 24, 2026 article, it lists three priority actions for the week, field events for the rep's accounts, contacts who have already registered for upcoming webinars, relevant marketing content to share, and other follow-up suggestions. Every message is composed from the recipient's own account list, so no two are alike. Ward built the digest with Claude Code and expanded it to every team he supports. Anthropic field marketing runs it for all of sales, reaching account executives across several sales segments.